# Decision guide: starting fresh or connecting a store with Shopify for Claude

The Shopify plugin for Claude describes two starting points in its marketplace listing. Which one applies depends on whether a Shopify store already exists.

**If you have an idea and no store yet,** the listing points to Shopify's AI store builder, which it says can turn a small business idea into an ecommerce website. The sequence has four steps: describe what you sell, create your store, add products, and sell online.

**If you already run a Shopify store,** you connect it to the plugin. According to the listing, a connected store lets you do four kinds of work:

1. Manage inventory across locations.
2. Create discount codes.
3. Review orders and customer details.
4. Pull analytics on how the store is performing.

**If you are checking whether your business fits,** compare it with the examples that the listing gives. It names print on demand businesses, digital product sellers, online boutiques, dropshippers and sellers who serve wholesale buyers. On sales channels, it states that Shopify supports selling online, in person, B2B (business to business), on marketplaces and internationally.

**If you are looking for tools that concern the shop as a whole,** the plugin has two: `get-shop-info` and `switch-shop`. Most of its other tools are named for a particular kind of record, such as a product, an order or a collection.